When a Java application streams structured output from Claude and wants the finished message typed to its own class, it names that class at the point of reading the result. In the Claude Java SDK, the events are collected by a `MessageAccumulator`, and the class goes into its `message` method: for a target called `BookList`, the call is `accumulator.message(BookList.class)`.

```java
MessageAccumulator accumulator = MessageAccumulator.create();
// feed the stream's events to accumulator::accumulate, then:
var result = accumulator.message(BookList.class);
```